A developer of a warehouse inventory agent switched on send-only-what's-new behavior for Claude API calls and got mixed timings. He can't tell whether the feature is working, partly working or off.

Request size answers that. With a message thread, calls after a conversation's first carry only new messages, so they should be small. His first check is the second request's bytes, which confirm whether the API accepted `thread`.

The second check is ongoing. When a follow-up call on the thread can't go on, the whole conversation is sent again, and an SDK helper may do that or drop the thread without surfacing an error. Each such event shows up as a large request after the first. He should log bytes per request, count those large ones, and report the count beside every timing, so that a slow run can be read against how often the thread failed.